Google Cloud's Agent Platform, as the inference provider for Claude Desktop on third-party (3P), uses a model inference host that depends on the region. Single regions use `<region>-aiplatform.googleapis.com`. The `global` region uses `aiplatform.googleapis.com`. The `eu` multi-region uses `aiplatform.eu.rep.googleapis.com`, and the `us` multi-region uses `aiplatform.us.rep.googleapis.com`. If `inferenceVertexBaseUrl` is set, the host of that URL takes the place of the regional one, and it's the host to allow on the perimeter firewall.